cURL requests to the Admin API for Enterprise Frontier Safeguards (EFS, beta) customer-owned storage on Amazon S3 carry three headers. `anthropic-version` is `2026-10-21`, and `anthropic-beta` is `efs-2026-10-01`. The `authorization` header sends a short-lived access token with the `org:admin` scope as a Bearer token, read from `$ANTHROPIC_AUTH_TOKEN`. The token's account must have the admin role.

```
anthropic-version: 2026-10-21
anthropic-beta: efs-2026-10-01
authorization: Bearer $ANTHROPIC_AUTH_TOKEN
```